**Claude Managed Agents: release status, platforms and data retention**

Claude Managed Agents is a beta feature, and its beta header is `managed-agents-2026-04-01`. The beta is offered on four platforms: the Claude API, Amazon Bedrock, Claude Platform on AWS, and Claude Models on Google Cloud (Anthropic managed). Managed Agents is not eligible for zero data retention (ZDR). The one exception is self-hosted Managed Agents under Legacy ZDR. Sessions are stateful resources, and their transcripts persist until you delete them.